**Charting account events per day from the Compliance API, I see members on outside domains vanish in mid-November 2026. Was their history purged?**

Nothing was purged. Until about 17:00 UTC on November 13, 2026, the Activity Feed could record account-level activities (such as `user_logged_out` or `trusted_device_enrolled`, which have a `null` `organization_id`) for members whose email domain the parent organization had not verified. Those earlier records stay in the feed.

What stopped is new recording: account-level activities are recorded only for members on verified domains. Your chart drops at that point for that reason. The older entries are readable with a parent organization key, though some details appear as placeholders for unverified domains, such as an `ip_address` of `0.0.0.0`.